Traffic from Claude for Foundation Models, a beta Swift package for Apple platforms, has two endpoints: the app and the Claude API. Apple is not in that request path and sees neither the prompts nor the responses. Charges land on the developer's Anthropic account at standard API pricing. For that reason the organization behind the account must hold an available credit balance or have an active billing method.